**Q: Is plain web search enough for Clinical Trial Forecast to list related trials?**

The skill states that `web_search` alone cannot list a registry search completely. Clinical Trial Forecast, in Anthropic's anthropics/life-sciences repository, therefore uses it for this purpose only when the sub-agent's brief says to build the list from web search, which happens in a run with no registry route.

For the search step's output, the skill tells the sub-agent to record only trial ids that appeared in a tool result. The sub-agent notes where the ids came from in `"source"` and puts the registry's total in `"total"`.